To tell which subscription a closing response belongs to, a Model Context Protocol (MCP) client on version 2026-07-28 relies on the JSON-RPC ID of its original `subscriptions/listen` request. If that request used `"id": "listen-1"`, the response has `"id": "listen-1"` too, and the `_meta` of its `SubscriptionsListenResult` repeats the value. The key that carries it there, mirroring the key on the notifications of that stream, is `io.modelcontextprotocol/subscriptionId`.